**Three admin wishes for Claude Code: block old versions, clear transcripts after a week, greet everyone with our guidelines. Possible?**

All three are managed settings keys:

```json
{
  "requiredMinimumVersion": "2.1.285",
  "cleanupPeriodDays": 7,
  "companyAnnouncements": [
    "Welcome to Acme Corp! Review our code guidelines at docs.example.com"
  ]
}
```

`requiredMinimumVersion` sets a floor on the Claude Code version; with this value, versions older than 2.1.285 refuse to start. `cleanupPeriodDays` set to `7` deletes session transcripts and some other local data after 7 days. `companyAnnouncements` takes an array of strings and shows a message to every user at startup. These values are examples, so pick your own, then deploy them as `managed-settings.json`, through MDM, or through server-managed settings.